So that users know what leaves their machine, a feedback submission about the TRES Finance plugin for Claude Code is preceded by a display of the conversation excerpt that will be sent. The user sees the excerpt together with the preview of the headline, description and tags, before anything is submitted. Claude is instructed to show it by the plugin's feedback skill, `tres-request-skill-update`.